Suppose Claude finishes its reply with `end_turn`, but a slow tool call that your code answered with `status: "running"` has not completed. Quitting at that moment would leave the call's result unsent, so the loop continues until it can deliver it. The beta tool runner in the Claude API SDKs does not support this pattern, which means the loop must be written by hand. The feature that works this way, and that requires a manual loop, is async tools.